A coworking-space operator posts a chat message whenever one of its Claude credentials changes state. The script assumes that a removed key vanishes from the list, so it has never once reported a removal.

In the Claude Admin API, deleted keys don't disappear: List API Keys keeps returning them. The signal to watch is each key's `status` field, which reflects what was done to the key:

| Action | `status` |
| --- | --- |
| Disabled | `"inactive"` |
| Re-enabled | `"active"` |
| Deleted | `"archived"` |

The script should compare `status` between runs and announce a deletion when the value becomes `"archived"`. A change to `"inactive"` deserves different wording, because disabling a Developer API key can be undone, while deleting one is permanent.